Once a broad market estimate is done, the next question is often about one slice of it, such as how large the opportunity is among mid-market companies of 100-500 employees and which players are winning there. The user can ask that in the same conversation. Slices by vertical or by geographic sub-market work too. In Claude Cowork, this is done with a follow-up prompt asking Claude to drill into the segment.